An organization's gateway or Foundry resource can tell which member is using Claude for M365 when Microsoft sign-in is in use, because the token the add-in sends there identifies that person. The identifiers attached to the member's model requests, by contrast, contain neither an email address nor an account ID. Both rules apply to members whose organization manages the add-in from the Enterprise Admin Console.